**The environment as the unit of trust**

The self-hosted environment, identified by its `environment_id`, is the unit of trust in the Vercel self-hosted sandbox quickstart (anthropics/claude-quickstarts). A self-hosted environment is a work queue of managed-agent sessions, and the quickstart's webhook function starts a Vercel Sandbox for sessions it claims from that queue. The quickstart warns that anyone who can create a session in your workspace with this `environment_id` gets a Sandbox on your Vercel bill.